**Q: My understanding is that one variant failing to regenerate doesn't kill the whole `design-space-explore` batch in Claude for Manufacturing. Correct?**

Correct. Under the procedure in `adapt-prior-model.md`, once the changed parameters are applied the model must regenerate with no failed feature, and a failure is reported with the feature that failed and why. In `design-space-explore` the row is marked `regeneration_failed` and the batch goes on. Path B of `rfq-to-quote`, which adapts a prior part's model, reacts differently: that quote line falls back to C2, meaning it is built from the drawing in a fresh new document.

The read-back that follows covers bodies, bounding box, volume and whatever else the caller records. Path B also checks each changed dimension against the drawing value it came from.